**Code review: a Python MCP client wrapper**

The submission below is a draft of two methods for the custom MCP Client class in `mcp_client.py`, from the Claude Academy course "Claude with Amazon Bedrock". That class wraps the Client Session, which belongs to the MCP (Model Context Protocol) Python SDK and is the real connection to the MCP server.

```python
async def list_tools(self) -> list[types.Tool]:
    result = await self.session().list_tools()
    return result

async def call_tool(
    self, tool_name: str, tool_input: dict
) -> types.CallToolResult | None:
    return await self.session().call_tool(tool_name, tool_input)
```

**Comment 1 (change requested).** The annotation on `list_tools` promises `list[types.Tool]`, yet the method returns the whole result object. The tools are in the result's `tools` attribute, so the method should read:

```python
async def list_tools(self) -> list[types.Tool]:
    result = await self.session().list_tools()
    return result.tools
```

**Comment 2 (approved).** The `call_tool` method is correct as written. It passes the tool name and the input dictionary to the session's `call_tool()`, awaits the call, and declares the return type `types.CallToolResult | None`.

**Comment 3 (reply to the author's question).** The author asked whether the wrapper class could be dropped, since both methods only forward to the session. It should stay. The session performs the low-level communication, but its resources must be cleaned up carefully at program shutdown, and the wrapper exists to manage that cleanup automatically. It also makes the session easier for the rest of the application to use.